Code that makes the model call a tool breaks when it moves to Claude Sonnet 5.6 from Claude Sonnet 5, Sonnet 4.6, Sonnet 4.5, Sonnet 4, Haiku 5.5 or Haiku 4.5. The Messages API answers with status 400 and the message `tool_choice: type "tool" and "any" are not supported for this model.` Merely counting tokens for such a request fails as well, since the token counting endpoint applies the rule. The unsupported feature is forced tool use, meaning a `tool_choice` whose type is `tool` or `any`.